**Are keys from a trusted organization always treated as safe in a limited sandbox?**

*We set up our sister organization as trusted. I've been telling the team that its keys never count as foreign in Managed Agents sandboxes. Correct?*

Almost, with one exception. Under the Claude API restrictions for `limited` networking cloud sandboxes in Claude Managed Agents (beta), access tokens and API keys from your trusted organizations don't count as coming from another organization. The exception is a call that triggers a Claude Code routine: there, the trusted organization's credential does count as another organization's. Also remember that some calls, such as deleting a memory store, fail with a key from any organization. For those operations, key ownership isn't what causes the failure.